**I used to read the MCP tool-interfaces and security community groups. What was the plan for them when the groups were reorganized?**

They had different fates in the plan. SEP-1302, the Model Context Protocol (MCP) governance proposal created on 2025-08-05, suggested retiring four Community Working Groups: agent-comms, load-balancing, tool-interfaces and schema-validation. The community security group was not retired. Along with server-identity, it was to merge with its Steering equivalent. On the Steering side, the same migration path listed Server Identity as a Working Group, focused on deliverables, and Security as an Interest Group, focused on discussion. The SEP has Final status and is preserved as a historical record, so later developments are not reflected in it.